A solo developer has a journaling app where users chat with Claude about their day. To cut the cost of resending history, she wrote a helper that digs into each request, finds the final piece of content and tags it by hand. She would like to delete that helper.

Claude API prompt caching has a simpler route. A breakpoint is the marker ending the prompt prefix to cache, and passing `cache_control` at the top level of `messages.create()` places it automatically on the last cacheable block. The top-level field looks like this:

```json
"cache_control": {"type": "ephemeral"}
```

This is the simplest option when fine-grained placement isn't needed. Marking a specific block remains the choice when the breakpoint must sit somewhere else, such as at the end of a shared preamble that is followed by a different question each time.